# Worked example: three requests in a Managed Agents session, seen as spans

An application uses the Anthropic SDK with OpenTelemetry set up for both the SDK and the Claude API. Each request below produces an SDK span whose child is the API span of the same name. The agent's work appears as `anthropic.session.turn` spans, which the API emits with the kind `INTERNAL`. A turn is the work on one session thread for one trigger, lasting from the thread's entry into the `running` state until it leaves that state.

**1. Create the session with non-empty `initial_events`.** The span is `anthropic.sessions.create`. Its `gen_ai.agent.id` identifies the agent that the session was created from, `gen_ai.agent.name` names it, `gen_ai.request.model` gives that agent's model (which runs the primary thread), and `anthropic.session.environment.id` identifies the environment. Had the request failed, the SDK span would lack the name and the model. The first turn, and any retry of it, is a child of the API span. With empty `initial_events`, this span would have no turn child.

**2. Send a `user.message` event.** In the Java SDK the call is `client.beta().sessions().events().send()`, and the span is `anthropic.sessions.events.send`. Each turn that starts because of the request's events is a child of the API span. If one turn reads several messages, its parent is the span for the first message's request.

**3. Raise the session budget.** The span is `anthropic.sessions.update`. Each turn that resumes because the request raises the budget is a child of the API span, and removing the budget has the same effect.

MCP client spans can also be children of all three API spans.